An agent whose job is to fetch public web pages and write summaries of them has narrow needs: it should only have to read the sites named in its task, using curl. Anthropic's claude-quickstarts repository records this expectation in its NVIDIA OpenShell policy example, where the wording is that such agents "should need read access to the sites a task names, through curl, and nothing else." The profile covering that kind of agent is called `hello`, and the statement appears in `policy/profiles/hello/task.md` under `managed-agents/self-hosted-sandboxes/openshell-policy/`.